**I'm calling Claude through the OpenAI SDK with an organization-scoped service account key. I changed the base URL, key and model name. Is that everything?**

There is one more piece. With Claude's OpenAI SDK compatibility layer, which lets an official OpenAI SDK reach the Claude API, a service account key scoped to the organization must be accompanied by the `anthropic-workspace-id` header. The same rule covers personal keys scoped to the organization. The header belongs on every request, so sending it once is not enough. A simple way to handle this is to configure `anthropic-workspace-id` as a default header on the client, so that each call carries it without further code.